**Porting an integration to Claude Managed Agents. Where do my own tools get declared, and what should I listen for?**

Declare them on the agent, giving each one `type` `"custom"`. The exchange then runs on events:

| Step | Managed Agents | Messages API equivalent |
| --- | --- | --- |
| Declare | On the agent, `type` `"custom"` | The request's `tools` |
| Receive a call | `agent.custom_tool_use` event | `tool_use` block |
| Return the result | `user.custom_tool_result` event | `tool_result` block |

Listen for `agent.custom_tool_use`, and reply to an allowed call with `user.custom_tool_result`. Custom tools in Managed Agents are available with all models on the Claude API, Amazon Bedrock, Claude Platform on AWS, and Claude Models on Google Cloud (Anthropic managed).